# Troubleshooting: "I can change members' seats, but I can't buy new ones" (Claude Enterprise)

**Symptom.** In a Claude Enterprise organization, you can open **Organization settings > Members** and change which seat type a member has, yet you can't reach **Organization settings > Organization and access** or purchase seats.

**Likely cause.** Reassigning seats and buying seats need different permissions. Admins and above can reassign seat types for members on the Members page. Purchasing is narrower: of the built-in roles, only Owners and Primary Owners can buy seats or access the Organization and access page. The built-in Admin role therefore allows the first task but not the second.

**Check.** Look up your role by clicking your name or initials in the lower left corner. The role is listed beside your organization's plan type.

**Fix.** Pick the option that matches what you find:

- If your role is Admin, ask an Owner or Primary Owner to make the purchase.
- If your organization uses custom roles, look at the Billing permission on yours. Org members whose custom role has Billing set to "Can manage" can also purchase seats.
- If you are an Owner or Primary Owner, buy the seats from **Organization settings > Organization and access**.

**Related situation: a purchase prompt appears during an invitation.** This is expected behavior. A seat can be purchased while adding a new member, and when no seat is available for the person being invited, the inviter is prompted to purchase one.